**Q: After running MCP tunnel setup with my own CA (Claude Enterprise, Docker Compose), I'll have two copies of `ca.key`. Which one stays?**

The copy in `data/own-ca` stays, because the setup component reads it. Move the original `ca.key` from the directory where you created it to your secrets manager. If you reused an existing certificate authority (CA), delete your working copy instead.

To get to that point, replace the `--register-ca` line of the `setup` service in `docker-compose.yaml` with:

```yaml
      - --ca-dir=/data/own-ca
```

Then copy the CA in and run setup from the deployment directory:

```bash
sudo install -d -m 0700 -o 65532 -g 65532 data/own-ca &&
  sudo install -m 0400 -o 65532 -g 65532 /path/to/ca.crt /path/to/ca.key data/own-ca/ &&
  docker compose run --rm -T setup
```